The sample run is Step 2 of the tabular-review skill in the corporate-legal plugin of Anthropic's claude-for-legal repository. It tells Claude not to fan out across the whole document set on an untested schema of columns. Claude is to run 3–5 documents first and show the user the rows, then adjust the schema, re-run the sample and confirm. The stated benefit is saving the user from a full run that has to be thrown out.